After switching to yesterday's conversation at his terminal, a mobile app developer picks up his phone and finds the old title and none of yesterday's messages. Yet a reply he types there lands in yesterday's conversation.

His phone is attached through Claude Code Remote Control, which follows whichever conversation is open in the terminal. After `/resume` switches conversations, the connected device doesn't receive the switched-to conversation's title or earlier history. After `/teleport` pulls a cloud session into the terminal, the device doesn't receive that conversation's earlier history. In both cases, new messages in both directions go to and from the conversation now open in the terminal.

To work on the original conversation from the phone again, he runs `/resume` in the terminal and switches back to it.

One exception applies: if the session has a share link, or Claude Code can't check for one, Remote Control disconnects on either command (v2.1.324 or later).